**Preflight steps before your first Claude Admin API call**

The Admin API manages an organization's members, invites, workspaces and API keys through code. Run through these checks before building on it.

1. **Identify the organization type.** Claude Console organizations and Claude Enterprise (claude.ai) organizations are eligible. An organization on the claude.ai Team plan is not. If your company is on Team and also has a Claude Console organization, point your automation at the Console organization.

2. **Confirm that an organization exists.** An individual Claude Console account can't create an Admin API key. Open the Organization settings page in the Claude Console, `platform.claude.com/settings/organization`, and set up an organization first.

3. **Get the matching credential.** In a Console organization, only members with the admin role can provision a Console Admin API key. An Enterprise organization creates an Enterprise Admin API key in claude.ai instead.

4. **Adjust the plan for Enterprise.** Among the core resources (members, invites, workspaces, API keys, service accounts and the federation resources), only members and invites apply to Enterprise, along with the organization info endpoint.

5. **Ask the API whose credential you hold.** The `/v1/organizations/me` endpoint returns the organization behind the credential, and it applies to both organization types. With the Python SDK:

```python
import anthropic

client = anthropic.Anthropic()
organization = client.organization.retrieve()

print(f"id: {organization.id}")
print(f"name: {organization.name}")
```

The JSON response has this shape:

```json
{
  "id": "12345678-1234-5678-1234-567812345678",
  "type": "organization",
  "name": "Organization Name"
}
```

A company with both a Console and an Enterprise organization should compare the returned `id` with the one it meant to manage before running anything that changes membership.